**Balance Trends (TRES Finance report)**

Balance Trends is the TRES Finance report that compares the current balance snapshot to the previous data collection cycle. Its API type is `BALANCE_TRENDS` and its category is Balance Reports. According to the tres-report-advisor catalog in the TRES Finance plugin for Claude Code, it has the same pivot tabs as Asset Balances (By Asset, By Wallet, By Platform, By Position, Cost Basis) plus a raw_data tab of 40 columns. Four trend columns are added: Previous Amount (T), Previous Fiat Value ($), Amount Change (T) and Fiat Value Change ($), with (T) meaning tokens and ($) fiat.